**The API shows a different display name than the `plugin.json` in our repo. Is something stale?**

Not necessarily. A plugin's manifest declares `name`, `displayName`, `description`, and `version`, and the Claude Enterprise Plugins API surfaces the last three as `display_name`, `description`, and `manifest_version` for the version members are served. Each is `null` if nothing was declared.

Git-synchronized plugins have a second place where these values come from: their entry in `marketplace.json`, the file listing the marketplace's plugins. That entry determines the plugin's `name`, and it is able to set `displayName`, `description`, and `version` too. What the API returns can therefore disagree with the plugin's own `plugin.json`, so look at the marketplace entry when the values differ.